# Interview Practice: Explaining the Message Batches API to a Hiring Panel

**"You have 60,000 documents to classify with Claude and a deadline of next week. Which API do you use?"**
The Message Batches API. The volume is large and nobody needs an immediate response, so sending synchronous Messages calls one at a time gives up a 50 percent cost reduction and higher throughput. Most batches finish in less than 1 hour.

**"Will all 60,000 fit in one batch?"**
By count, yes, since the ceiling is 100,000 Message requests. A batch is also capped at 256 MB, and whichever limit is reached first applies, so long documents could force a split.

**"Does batching restrict your model or platform?"**
All active Claude models support it, from Claude Fable 5.2, Claude Mythos 5.2, Claude Opus 5.6, Claude Sonnet 5.6 and Claude Haiku 5.5 back to earlier ones such as `claude-haiku-4-5-20251001` and `claude-opus-4-5-20251101`. The feature is stable on the Claude API, Claude Platform on AWS, and Claude Models on Google Cloud (Anthropic managed).

**"What would you tell the team about data retention?"**
The Message Batches API is not eligible for zero data retention (ZDR). It requires asynchronous storage and has 29-day retention.

**"Is the Workspace spend limit a hard stop for batches?"**
Not exactly. High throughput and concurrent processing mean batches might go slightly over the spend limit configured for the Workspace in the Claude Console. Rate limits also apply in two places: to Batches API HTTP requests, and to the number of batched requests waiting to be processed.